**Avoiding a premature advisor call**

An advisor call made before the executor model has read the problem or collected context may take the place of one that would have come at a better moment. With Claude Platform's advisor tool (beta), where an executor consults a higher-intelligence model, a reminder message can cause exactly that. Start by recording the turn at which your executor first calls the advisor unprompted. For an executor that calls dependably from about turn N, schedule the mid-conversation nudge later than that by giving the loop's `NUDGE_TURN` constant a value above N.